**Why is the chart in my Claude Docs report still showing last week's numbers?**

*I assumed that since Claude pulled the data from my connected tools, the chart would stay in sync. Is something broken?*

Nothing is broken. Claude Docs, the living-document type of artifact available on paid Claude plans, treats an embedded chart or diagram as a snapshot. It is not a live feed. It reflects the data Claude pulled at the time it built the chart, and it stays that way even after the numbers change in the connected tool. The visual changes only when someone asks Claude to refresh it. The word "living" describes the document itself: you, your colleagues and Claude can edit it together, with changes saved as you go.